An in-house lawyer's communications may carry no privilege whatever in France, Belgium and some other EU countries, where such lawyers may not belong to the bar. Germany is different: its Syndikusanwalt occupies a hybrid position, so the outcome turns on the lawyer's capacity and on whether the "advocate" role or the "employee" role covers the communication. Registration rules from after 2016 altered that German analysis. Claude is given these jurisdiction notes by the privilege-log-review skill in the litigation-legal plugin of Anthropic's claude-for-legal repository.